Customer-managed encryption keys (CMEK) aren't yet supported by the new unified Claude experience, the Enterprise experience that joins chat and Cowork and appears in admin settings as Chat and Cowork unified. If an organization turns on CMEK after it has already turned on the new experience, the experience becomes unavailable. CMEK support is planned for a later release.